**Q: An AI company's course for artists is obviously going to tell me to put AI into everything, right?**

It takes the opposite starting position. The Claude Academy course "AI Fluency for creative work" deliberately begins with no AI use at all. From that baseline it hands you two analytical tools: the Creative Value Lens, which looks at the kinds of value your work produces, and the Production Lens, which looks at what the work costs to make and how technology acts on those costs. You use the two lenses to decide whether AI belongs in your practice, and if it does, where and how.